**Q: Our log shows `public_mobile_apps_enabled` going to false in Claude's Compliance API. I take it every Claude mobile app is now shut off, Intune included?**

Not necessarily. The `public_mobile_apps_enabled` entry covers Claude's mobile apps other than Claude for Intune, for example Claude for iOS and Claude for Android. It appears in the `updates` array of a `ClaudeOrganizationSettingsUpdated` activity from `GET /v1/compliance/activities` and reflects the "Mobile app restriction" setting.

A `current_value` of false means that those apps are blocked, and two options produce it: "Block unmanaged apps" and "Block all mobile apps". False alone therefore can't tell you which one was picked. True or null means that the setting doesn't block them, matching "No restriction". Claude for Intune has a separate entry type, `managed_mobile_apps_enabled`, where false means blocked.